Before scheduling any integration work, Beatriz wants a quick terminal check that her new key can read which connectors her colleagues use. She is a systems administrator at a university whose organization is on a Claude Enterprise plan.

A bare curl call to Get Connector Usage is enough:

```bash
curl https://api.anthropic.com/v1/organizations/analytics/connectors \
    -H 'anthropic-version: 2026-10-21' \
    -H "Authorization: Bearer $ANTHROPIC_API_KEY"
```

The key goes in the `Authorization` header as a Bearer token, read here from the `ANTHROPIC_API_KEY` environment variable. The second header, `anthropic-version: 2026-10-21`, sets the API version. The endpoint is a GET on `/v1/organizations/analytics/connectors`, and this minimal form sends no query parameters.

Two conditions apply: the organization must be on Claude Enterprise, and the key must have the `read:analytics` scope. A 200 response contains `data`, with connector usage rows sorted by connector name, and `next_page`, the pagination cursor.